**What Claude Code reports by default on each model provider**

Claude Code can reach Claude through the Claude API or through one of four other providers: Amazon Bedrock, Google Cloud's Agent Platform, Microsoft Foundry and Claude Platform on AWS. On those four, three kinds of reporting start out disabled: usage metrics (telemetry), error reports, and bug reports submitted with `/feedback`.

The off-by-default state depends on the provider's environment variable being set to 1:

| Provider | Variable that must be 1 |
| - | - |
| Google Cloud's Agent Platform | `CLAUDE_CODE_USE_VERTEX` |
| Amazon Bedrock | `CLAUDE_CODE_USE_BEDROCK` |
| Microsoft Foundry | `CLAUDE_CODE_USE_FOUNDRY` |
| Claude Platform on AWS | `CLAUDE_CODE_USE_ANTHROPIC_AWS` |

Two services ignore the choice of provider. The session quality survey, which is the "How is Claude doing this session?" prompt, is on by default on the Claude API and on all four other providers, and `CLAUDE_CODE_DISABLE_FEEDBACK_SURVEY=1` turns it off. The WebFetch domain safety check, which compares a hostname with Anthropic's blocklist before a fetch, also runs by default everywhere.

Two situations change these defaults. When a host platform sets `CLAUDE_CODE_PROVIDER_MANAGED_BY_HOST`, metrics switch to on by default for the four providers and can be turned off with the usual `DISABLE_TELEMETRY` variable, while error reporting and `/feedback` reports stay off by default. In a signed-in Claude apps gateway session, the gateway credential itself disables usage analytics, error reporting and survey ratings to Anthropic, and there is no setting that turns them back on.